**Q: I keep forgetting the constant names. Which underline, border and numbering options does the resume-generator demo's `docx` tutorial list?**

The quick reference in `docx-js.md`, the DOCX Library Tutorial in the resume-generator demo of anthropics/claude-agent-sdk-demos, lists these constants for the `docx` JavaScript library:

- **Underlines:** `SINGLE`, `DOUBLE`, `WAVY`, `DASH`
- **Borders:** `SINGLE`, `DOUBLE`, `DASHED`, `DOTTED`
- **Numbering:** `DECIMAL` (1,2,3), `UPPER_ROMAN` (I,II,III), `LOWER_LETTER` (a,b,c)

The dashed option is named differently in two lists: `DASH` for underlines and `DASHED` for borders. The tutorial's examples reach these constants through `UnderlineType`, `BorderStyle` and `LevelFormat`:

```javascript
new TextRun({ text: "Underlined", underline: { type: UnderlineType.DOUBLE, color: "FF0000" } })
const tableBorder = { style: BorderStyle.SINGLE, size: 1, color: "CCCCCC" };
```

A numbered list level uses `format: LevelFormat.DECIMAL` in the same fashion.